Two request habits can cause a 400 error after a switch to Claude Opus 5.6 (`claude-opus-5-6`) on the Messages API. One is ending the conversation with a prewritten assistant turn, known as prefill. The `messages` list (`Messages` in C# and Go) must not finish with such a turn. The other is tuning sampling, so migrated code needs to drop `temperature`, `top_p`, and `top_k` from the request.